**Handling broken thinking on a platform with no opt-in field**

Suppose Claude is reached through a cloud platform that does not offer the `drop_block`/`error` controls, and a request with edited history returns a 400 from the preserved-thinking check. No opt-in test is possible there. The app removes the thinking, resends, and both records and persists that removal, a recovery called strip-and-retry. For monitoring on any platform, inspect the response itself, since nothing else shows the result, and remember that each platform decides whether a 200 carries the diagnosis header.